The on-call Bundle in Claude Tag is the Bundle that claude.ai attaches as part of an on-call setup. Through the Claude Tag API, a beta for Claude Enterprise organizations only, it can be listed and read. An attempt to change its contents, meaning its instructions, repositories, plugins, credentials, or domain entries, returns `400` with the error code `bundle_on_call`.